**Budgeting for refused requests: one charge or two?**

*I'm building a cost spreadsheet. Our app requests Claude Opus 5.5, and the Claude SDK's refusal middleware lists Claude Opus 4.8 as the backup. Which price do I enter for a request that gets handed over?*

Enter the backup model's price for the retry. Client-side fallback, the beta SDK middleware that resends a refused request to the next model in your list, makes every retry its own request and bills it at the prices of the model that receives it, here Claude Opus 4.8. The refused request is also billed in some cases, so don't assume that the first attempt is free. The middleware redeems fallback credit for you, which keeps a cached conversation from being billed as a second cache write.